Nobody on the team that inherited a library's catalog-search agent can say which address the server listens on, or who set it. One teammate suggests reading every config file and container definition by hand.

The startup log of a self-hosted Claude Managed Agents server is a faster place to look. When it starts, the server logs the settings that were set and most of the defaults, and each entry says where its value came from:

```text
server.addr=0.0.0.0:8400 (file)
```

This line shows that `server.addr` is `0.0.0.0:8400` and that the value came from the settings file. The origin matters because an environment variable overrides the file, and the file overrides the default. The log covers most defaults, not all of them. It won't reveal a secret's value either, since the server logs `***` in place of a secret.